**Offering a list of choices from a mod**

When a Claude Code mod wants the user to pick one item, such as Small or Large, it describes the choices as objects with a `value` and a `label`. The list can't be empty, and each `value` has to be unique. This list is the `options` prop of a `Select` dropdown, and Claude Code calls the element's `onSelect(value)` function once the user picks.

```javascript
const options = [{ value: 'sm', label: 'Small' }, { value: 'lg', label: 'Large' }]
Select({ key: 'size', options, onSelect: pickSize })
```